Access Transparency that starts because of a customer-managed encryption key (CMEK) does not cross organization boundaries. The feature records when Anthropic personnel view covered content, and attaching a key can turn it on within the organization where the key is attached. Other organizations under the same parent organization don't get Access Transparency from that attachment.